# Decision guide: which Managed Agents objects can be archived or deleted in Rust

Cleanup code written with the Anthropic Rust SDK can't assume that every Managed Agents object has the same methods. The objects below are all reached through the beta namespace, `client.beta()`, and they differ in whether they offer `archive`, `delete` or both.

| Object | `archive` | `delete` |
| --- | --- | --- |
| Vault | yes | yes |
| Vault credential | yes | yes |
| Memory store | yes | yes |
| Deployment | yes | no |
| Session thread | yes | no |
| Session resource | no | yes |

**For a memory store**, either method is available on `client.beta().memory_stores()`. `archive` calls `POST /v1/memory_stores/{memory_store_id}/archive` and returns `BetaManagedAgentsMemoryStore`, the same type as `create`, `retrieve` and `update`. `delete` sends DELETE to `/v1/memory_stores/{memory_store_id}` and returns `BetaManagedAgentsDeletedMemoryStore`. To find stores first, `list(MemoryStoreListParams)` calls `GET /v1/memory_stores` and returns `Page<BetaManagedAgentsMemoryStore>`.

**For a deployment**, `client.beta().deployments()` offers state changes in place of deletion. `archive(DeploymentArchiveParams)` POSTs to `/v1/deployments/{deployment_id}/archive`. `pause(DeploymentPauseParams)` and its counterpart `unpause(DeploymentUnpauseParams)` POST to `/pause` and `/unpause` under the same deployment path. All three return `BetaManagedAgentsDeployment`.

**For a session thread**, `client.beta().sessions().threads()` has `archive(ThreadArchiveParams)`, which calls `POST /v1/sessions/{session_id}/threads/{thread_id}/archive` and returns `BetaManagedAgentsSessionThread`. The accessor's only other methods are `retrieve` and `list`, so it cannot create, update or delete a thread.

**For a session resource**, the method to use is `delete` on `client.beta().sessions().resources()`, because that accessor has no `archive`.